**Q: My sense is that a better answer does more for cart size than shaving a bit of response time. Does Anthropic's experience back that up?**

Yes. The authors of Anthropic's commerce agents guide (September 2, 2026) agree that latency matters, with consumer surfaces the least forgiving. Yet on agentic surfaces they consistently saw outcome quality move metrics like retention, engagement and cart size. Whether the answer was relevant and the task actually completed mattered more than marginal latency gains.

Their advice is to attack latency on two fronts without spending intelligence to do it. Minimize end-to-end latency through good engineering, and lower perceived latency as well, since time spent watching an agent work reads as progress.